Both halves of a divided eval need to come from one population when a Claude API prompt is improved round by round (a hillclimb) on one half and checked on the other. Assign cases by random draw, stratified on `tags[0]`, and keep baseline scores out of the assignment entirely. Attention to weak spots is not lost, since the hillclimb's analyzer can concentrate on whichever train cases fail. The result of this procedure is a random, stratified train/test split.